**Data retention in the unified Claude experience**

The unified Claude experience, which merges Chat and Cowork for Claude Enterprise, keeps the conversation on record: chat history, sharing, export, the Compliance API, and the data retention setting all work from the conversation. Conversations, and the cloud sessions started in them, follow member deletion or the organization's custom retention setting, which has a 30-day minimum. Custom retention does not cover standalone Cowork cloud sessions, scheduled task runs, Cowork history stored on a member's computer, or memory of members who have left the organization.